**Q: Does the Slack admin API for Claude only flip settings, or does it also govern what Claude can reach?**

Both. You're describing the Claude Tag API, a beta for Claude Enterprise organizations. The thing it manages is Claude Tag, where Claude behaves like a colleague in Slack: a person mentions Claude in a channel, and the answer appears in the thread.

Its job splits in two. One half is settings: you change them for Slack channels and workspaces, and you audit them. The other half is access: you control what Claude can use in those channels and workspaces. So a single API answers "how should Claude behave here?" as well as "what is Claude allowed to touch here?"